**The `user_profile_id` path parameter of Create Enrollment URL**

`user_profile_id` is the only path parameter of Create Enrollment URL, the beta User Profiles API endpoint that makes a Verification Portal link for a profile's end customer from Claude Platform on AWS. It is a string containing the ID of the user profile that the enrollment URL is created for, and such IDs have the form `uprof_...`. The value fills the placeholder in the request path:

```
POST /v1/user_profiles/{user_profile_id}/enrollment_url
```

On the Claude API, an action URL is created instead of an enrollment URL.